Each new Anthropic access token can be backed by a JWT-SVID (identity token) fetched on demand from the Idira Secure Workload Access (SWA) Agent, because the Anthropic Python SDK invokes your fetching function whenever it needs one. Pass the function itself, uncalled, together with the rule, organization, service account, and workspace IDs. The object that bundles them is `WorkloadIdentityCredentials`:

```python
import os
import anthropic
from anthropic import WorkloadIdentityCredentials
from spiffe import JwtSource

jwt_source = JwtSource()


def fetch_jwt_svid() -> str:
    return jwt_source.fetch_svid(audience={"https://api.anthropic.com"}).token


client = anthropic.Anthropic(
    credentials=WorkloadIdentityCredentials(
        identity_token_provider=fetch_jwt_svid,
        federation_rule_id=os.environ["ANTHROPIC_FEDERATION_RULE_ID"],
        organization_id=os.environ["ANTHROPIC_ORGANIZATION_ID"],
        service_account_id=os.environ["ANTHROPIC_SERVICE_ACCOUNT_ID"],
        workspace_id=os.environ.get("ANTHROPIC_WORKSPACE_ID"),
    ),
)
```